# Decision Guide: Where Does the Image Live Before Claude Sees It?

An image block in the Claude API contains a `source` object describing how the picture is supplied. Two forms exist, and in a Python program the location of the image usually settles which one to write.

| Situation | Source form | Fields in `source` | Preparation |
|---|---|---|---|
| The image is a file on the machine running the code | base64 | `type`, `media_type`, `data` | Read and encode the file |
| The image is available at a web address | URL | `type`, `url` | None beyond knowing the address |

**If the picture has an address,** such as `https://example.com/image.png`, pass that address and skip file handling entirely. The object has two entries:

```python
source = {"type": "url", "url": "https://example.com/image.png"}
```

**If the picture is a local file,** its contents travel inside the request as base64, a way of writing binary data as text. After importing the `base64` module, the code opens the file in `"rb"` mode, passes its bytes to `base64.standard_b64encode`, and calls `.decode("utf-8")` so that the outcome is a string. That string fills `data`, and `media_type` names the format:

```python
import base64

with open("image.png", "rb") as f:
    image_data = base64.standard_b64encode(f.read()).decode("utf-8")

source = {"type": "base64", "media_type": "image/png", "data": image_data}
```

The fields belong to their own form. `media_type` and `data` go with `"type": "base64"`, while `url` goes with `"type": "url"`. Whichever dictionary results, it is wrapped the same way, as `{"type": "image", "source": source}`, and placed in the user message's `content` list next to the text of the question.